An OpenTelemetry Collector left at its defaults isn't ready to receive Claude API spans. Its OTLP/HTTP receiver listens on port 4318 unless configured otherwise, while a Claude telemetry destination (the endpoint and authentication that the API sends spans to) needs an HTTPS URL on port 443. Two remedies work. Reconfigure the receiver so that it accepts HTTPS on port 443, or place a load balancer or reverse proxy in front of the Collector.